A packaged skill handed to the user is the final output of a PowerPoint template workflow in Anthropic's anthropics/financial-services repository. Before delivery, Claude is to study the template's layouts, placeholders and dimensions, then produce a skill directory holding `assets/` and `SKILL.md`. Validation comes next, done by creating an example presentation, and packaging follows it. The slash command that lays out this sequence is `ppt-template`, found in the repository's financial-analysis plugin.